**I'm building a virtual camera overlay for Zoom, and my first draw calls sometimes fail right after startup. Why would that happen?**

Timing is the likely cause. Camera mode, the Layers API mode that Zoom Apps use for virtual camera overlays, relies on CEF, and CEF takes time to initialize. Draw calls such as `drawImage` and `drawWebView` may fail if they are made too early. The zoom-apps-sdk skill in the Zoom plugin (anthropics/knowledge-work-plugins) describes this as a race condition and recommends retrying with exponential backoff, meaning the wait grows longer after each failed attempt. Its camera mode example is `examples/layers-camera.md`.